An order-booking bot built on the Claude API sometimes receives a tool call that ends halfway through its arguments. Dele wrote a patch that pulls out whichever fields made it through, runs the tool on his side and sends the result back.

That patch is the wrong repair. A tool use block is the part of Claude's response that requests a tool call with its input. For a response with an incomplete tool use block, the Claude Cookbook guide "Retrieval augmented generation" (July 2, 2024, written for older Claude 3 models) gave a simple fix: increase the `max_tokens` parameter so that the full block comes back.

Extracting partial information and executing the tool client-side was not the recommended approach, and it could lead to errors or unexpected behavior. Dele should remove the salvage code and send the request with a higher `max_tokens` value.